**Q: Claude Code won't open and says something about "before a session can start". I thought it just carried on when it couldn't load org settings?**

Often it won't. On a Team or Enterprise claude.ai login saved by the CLI or the VS Code extension, Anthropic usually requires your organization's settings before a session starts, and that requirement overrides the normal launch behavior. A startup message containing `before a session can start` or `Your Claude session has expired` means it applies.

Cases that block a session include an expired sign-in, which you fix by running:

```
claude auth login
```

Another is Claude Code having neither the settings nor a recent cached copy. For that, check that the machine can reach `api.anthropic.com`.